A university's collaboration manager, Dr. Osei, wants a directory of every public Zoom chat channel on the account, with activity logs so she can see which channels are still in use.

For this she needs `chat_channel:read:admin`, the classic Zoom OAuth scope described as "View all users' team chat channels". The scopes reference in the Zoom plugin of Anthropic's knowledge-work-plugins repository lists four APIs under it that the user-level `chat_channel:read` lacks: List channel activity logs, List channel members (Groups), List account's public channels, and Get retention policy of a channel. Two of these, List account's public channels and List channel activity logs, are the calls her directory depends on.

The admin scope is missing one call in the other direction. List the members of a mention group appears under `chat_channel:read` but is not listed under `chat_channel:read:admin`.